`SplitScore` carries a score with an optional unpaired confidence interval in hillclimb state schema v2 (claude-api skill eval reports). When two variants' `SplitScore` intervals overlap, that is not proof that they perform the same. `PairedDelta`, which builds its interval over per-case differences between variant and reference, is the more powerful test because between-case variance cancels. It can be clearly non-zero even while the unpaired intervals overlap.